The Compliance API Activity Feed on Claude Platform carries `anthropic_access` events, which Access Transparency records when someone at Anthropic views your data. A feed with none of these events shows no access by Anthropic personnel for everything Access Transparency covers, and the result extends no further than that coverage. Timing limits it too, because an event can arrive up to 2 business days after the access it records.